**Questions and answers on Claude Code artifacts**

*When did Anthropic announce them, and at what stage?*
The announcement is dated June 18, 2026, and it labeled the feature a beta. Its headline was "Claude Code can turn its work into shareable artifacts".

*What does Claude Code produce?*
The output, called an artifact, is a web page that is both live and interactive. Claude Code makes it from the full context of the session.

*Does the page stay fixed once it is created?*
No. An artifact updates as the session works, so it follows the task as the task moves on.

*What kinds of pages did Anthropic suggest?*
Its examples were system explainers, release checklists, pull request walkthroughs and dashboards.

*If artifacts are shareable, are they visible to others from the start?*
They are not visible to others by default. Anthropic states, "Every artifact is private to its author by default."

*Which accounts and tools did the beta cover?*
At announcement it covered Team and Enterprise organizations, and it was available from two places, the Claude Code CLI (command-line interface) and the desktop app.

*What is used to view an artifact?*
The pages open in any browser.